Two developers at a fintech company disagree about whether a dashboard tweak has to be finished this cycle or is merely nice to have. Their team lead wants a ranking that settles the question and shows who owns each piece of work.

The `/sprint-planning` skill in Anthropic's product-management plugin (repository anthropics/knowledge-work-plugins) ranks its sprint backlog in three priorities. P0 means "must ship", P1 means "should ship" and P2 means "stretch". Each item also lists an estimate in points, an owner and its dependencies. The rows follow the columns Priority, Item, Estimate, Owner and Dependencies:

```markdown
| P0 | [Must ship] | [X] pts | [Person] | [None / Blocked by X] |
| P1 | [Should ship] | [X] pts | [Person] | [None] |
| P2 | [Stretch] | [X] pts | [Person] | [None] |
```

Once the lead places the dashboard tweak in one of these rows, its standing is explicit.